**One session or every session: Claude Code variables in CMD**

A Claude Code variable that should be present in each Windows CMD session is stored with `setx`, followed by opening a new terminal:

```batch
setx API_TIMEOUT_MS "1200000"
```

When the value is needed just for the terminal you are working in, assign it there before you launch Claude Code. The command for that is `set`, as in `set API_TIMEOUT_MS=1200000`, with `claude` typed next.